**An MCP tunnel's `domain` and certificate**

The `domain` of an Anthropic MCP tunnel decides which traffic uses the tunnel: any MCP server URL whose host is a subdomain of that value goes through it. An MCP tunnel is the path that lets Anthropic reach MCP servers inside a private network. A matching host is not enough by itself, because a tunnel refuses MCP traffic until it has a certificate. The Anthropic Terraform provider names that certificate `anthropic_beta_tunnel_certificate`.